**Who runs the code that issues an agent's tool calls?**

In some Claude Managed Agents sessions, tool calls come out of scripts that the agent authors and that Anthropic's servers run. A client log of such a session holds the ordinary events for each call that ran and nothing for the script behind them, since no event exposes it. This is how async tools work, the feature that a session gets only when it is created with `async_tools={"type": "enabled"}`. The Messages API has a different feature that is also named async tools.